# How to stand up an OAuth-protected MCP server in TypeScript

This recipe builds the TypeScript example server for Model Context Protocol (MCP) authorization, protocol version 2026-07-28. The finished server exposes one tool, `add`, at `http://localhost:3000/mcp`. It requires the `mcp:tools` scope and accepts JWT access tokens signed with RS256.

**1. Install the packages.** You need the MCP TypeScript SDK, the `jose` JWT library and Zod 4.

```bash
npm install @modelcontextprotocol/server@^2.3.0 @modelcontextprotocol/express@^2.0.2 \
  @modelcontextprotocol/node express jose zod@4
npm install --save-dev tsx @types/express
```

**2. Set `"type": "module"` in `package.json`** and create `server.ts`.

**3. Define the MCP server.** `createServer` returns a new `McpServer` (from `@modelcontextprotocol/server`) with its tool registered.

```typescript
function createServer() {
  const server = new McpServer({ name: "math", version: "1.0.0" });
  server.registerTool(
    "add",
    {
      description: "Add two numbers together",
      inputSchema: z.object({ a: z.number(), b: z.number() }),
    },
    async ({ a, b }) => ({
      content: [{ type: "text", text: String(a + b) }],
    }),
  );
  return server;
}
```

**4. Wire up Express.** Here `oauthMetadata` is the authorization server's metadata document, and `requireAuth` is the middleware returned by `requireBearerAuth`.

```typescript
const MCP_SERVER_URL = new URL("http://localhost:3000/mcp");
const app = createMcpExpressApp();

app.use(
  mcpAuthMetadataRouter({
    oauthMetadata,
    resourceServerUrl: MCP_SERVER_URL,
    scopesSupported: ["mcp:tools"],
  }),
);

const handler = toNodeHandler(createMcpHandler(createServer));
app.all("/mcp", requireAuth, (req, res) => void handler(req, res, req.body));

app.listen(3000, "127.0.0.1", (error) => {
  if (error) throw error;
  console.log(`MCP server listening on ${MCP_SERVER_URL}`);
});
```

`createMcpExpressApp` and `mcpAuthMetadataRouter` come from `@modelcontextprotocol/express`. The first checks the `Host` and `Origin` headers of a server bound to localhost. The second publishes the Protected Resource Metadata document, which names the authorization servers for this MCP server, at `/.well-known/oauth-protected-resource/mcp`. It also mirrors the authorization server metadata for older clients that look for it on the MCP server. Import `toNodeHandler` from `@modelcontextprotocol/node` and `createMcpHandler` from `@modelcontextprotocol/server`.

**5. Start it.**

```bash
npx tsx server.ts
```